Jay Martin, Marketing and Communications Manager at Montgomery County Food Bank in Texas, was an early adopter of Claude. According to the food bank's Claude customer case study, he saw capability climbing quickly when Claude Opus 4 arrived and told President and CEO Scott Burns, and the food bank signed up for a nonprofit license. Martin said: "It felt like having a coworker I could explain the mission of the food bank to and not have to re-explain."